A product manager curious about Claude might simply want to hold a conversation with it before the engineering team starts on a Claude API integration. Anthropic directs anyone looking to chat with Claude to one website for this. That website is claude.ai, and its full address is https://claude.ai.